The Claude Compliance API integrations are a set of 28 connections that Anthropic announced in a Claude changelog entry titled "Introducing integrations with 28 security and compliance tools." They link Claude to security and compliance tools that an organization's team already runs. Not all 28 were fully released at the time of the announcement: Anthropic described some of them as in preview or coming soon.